# What an application takes on when it schedules its own summaries

Long conversations with Claude eventually approach the context window, the limit on how much a model can take in. On-demand compaction lets the application pick the moment to condense one: it sends the messages with `"compaction": {"type": "summarize"}` and receives a `compaction` block holding a summary. The feature is in beta on the Claude API, Amazon Bedrock, Claude Platform on AWS, Google Cloud and Microsoft Foundry. Control over timing brings four duties.

The first is confirming that the chosen model can do it. A call to the Models API with the `compact-2026-09-04` beta header returns the model's `capabilities.compaction` field, named `Capabilities.Compaction` in C# and Go.

The second is acting early enough. The compaction request contains the whole conversation, and that conversation must fit the model's context window like any other input. Compaction therefore comes before the history outgrows the window.

The third is editing the history. The application puts the block at the start of `messages` and deletes the messages that it summarizes. Threshold compaction, the other kind, reverses this arrangement: its block comes after the summarized messages, and the API discards them without help.

The fourth is knowing where the summary ends. It covers only what the compaction request carried. Suppose that request ended on a user's question, and Claude's answer arrived before the summary did. The answer lies outside the summary and belongs directly behind the block, unmodified. The history then opens with two consecutive `assistant` messages, which is fine because the block leads. Messages after the block reach Claude as sent, and compaction in the background builds on this placement of later turns.